**Conditions for using an IP allowlist**

The IP allowlist is an optional, organization-level control that limits the IP addresses your organization's requests can come from, and it appears among the security settings for Claude Managed Agents (beta). An organization admin sets it up. It is worth considering when two things are true: you use the first-party Claude API, and your requests leave from fixed public IP addresses that you control. Compile the list carefully, since an address you miss can be locked out.